A marketing analyst, Nadia, asked Claude through the Anthropic API for a chart of campaign results. The reply describes the plot it made, yet no image has appeared on her machine, and she wants it for a slide.

Files that Claude generates with the code execution tool, such as plots or reports, are stored in the container, the isolated Docker environment where Claude's Python code runs. They can be downloaded with the Files API. To find the file, Nadia looks through the response for blocks with `type: "bash_code_execution_output"`, which contain the file IDs for generated content. She then passes the ID to a download step. Here `download_file` is a Python helper function, and the string stands for the ID that she found:

```python
download_file("file_id_from_response")
```